The thirty-day playbook in the Claude Code champion kit is a loose, freely adjustable plan for an engineer promoting Claude Code in a team. Week 1 covers creating the channel, pinning the Quickstart, and posting two or three personal examples with the prompts included. It is working if a few colleagues react or reply and at least one question is asked. Week 2 starts the weekly show-and-tell thread, answers every question publicly, and shares one custom skill or `CLAUDE.md` snippet. Its signal is someone else posting an example of their own.